Modified Intent-to-Treat (mITT) is an optional analysis population in the clinical-trial-protocol skill from Anthropic's anthropics/healthcare repository. It covers all randomized participants who received at least one dose of study intervention and excludes those randomized but never dosed, for example after consent withdrawal before dosing. The skill allows mITT as the primary efficacy population if specified, or as a supportive efficacy analysis. Using it as primary requires a justification, and the skill's sample wording is "Participants never dosed have no opportunity to benefit".